The Contentful MCP plugin, listed in the Claude marketplace with the tagline "Manage your content from Claude," names tools that work on Contentful environments, locales and tags. Environments have `create_environment` and `delete_environment`. Locales have `create_locale` and `delete_locale`. For tags, the tools include `create_tag`. Which of them AI clients can use is set by space admins in a dashboard.